Twelve months is the fallback threshold for flagging an IPS (investment policy statement) as stale, and it applies only when the firm's own review cadence is not on file. In that case the advisor is also asked what the firm's policy really is. Otherwise the IPS's "last reviewed" date is checked against the stated cadence. Staleness appears as a note beside the drift table, and the rebalance proceeds regardless. Anthropic's Claude for Financial Advisors plugin sets this check in its portfolio-rebalance-review skill, which calls 12 months a common industry norm for fiduciary accounts.